Store managers at a frozen-yogurt franchise ask an assistant about the operations manual, then phone head office anyway to ask "where does it say that?" The answers are usable, but nobody can trace them back to the manual.

The citations feature of the Claude API is built for applications like this one, which answer questions about documents and need to track and verify the source behind each claim. It returns the exact passages that support each claim, so head office can check an answer and the app can show managers the original wording.

To use it, send the manual as a PDF, plain text or custom content document with `citations.enabled=true`. All active Claude models support the feature. It cites text only, and it can't be combined with structured outputs: adding `output_config.format` to such a request returns a 400 error.